**Which name goes after the @ when installing the claude-api plugin?**

*I added `anthropics/skills` as a marketplace in Claude Code, and I guessed the install command would reuse that name. Did I guess right?*

No, the two commands use different names. The marketplace is added as `anthropics/skills`, while the install command refers to `anthropic-agent-skills`. Run them in this order:

```text
/plugin marketplace add anthropics/skills
/plugin install claude-api@anthropic-agent-skills
```

That installs the `claude-api` skill, Claude's reference material for building on the Claude API, as a Claude Code plugin. If you'd like to avoid the manual commands, ask Claude Code to do the install:

```text
Install the claude-api plugin from the anthropics/skills plugin marketplace
```